A Developer API key scoped to one workspace is the credential for developing with Claude for Foundation Models without App Attest. You obtain it from the Claude Console at `https://platform.claude.com/` and pass it through `.apiKey` in the `auth:` parameter. It matters for Simulator work, because App Attest doesn't work in the Simulator. Shipping an app built on this beta Swift package still requires App Attest or a proxy on your own back end.